A new hire on an oncology strategy team will soon read several competitor reports and wants to know in advance where each kind of information sits. Reports from the asset-comps skill, in Anthropic's anthropics/life-sciences GitHub repository, follow one template for the competitive map. Its title has this shape:

```markdown
# [Asset Name] ([Company]): [Stage] [Mechanism] for [Indication]
```

The headings then run in a fixed order. Bottom line comes first, followed by Main rivals against the asset and Standard of Care Context. Next are the category sections, with names such as "First-Line Therapies" or "EGFR-mutant". Adjacent Mechanisms follows and covers different targets competing for the same patients. The map finishes with Pipeline, Withdrawn/Failed, Competitive Dynamics, Gaps and Sources. Knowing this order, he can go to Withdrawn/Failed near the end for failed programs, or to the top for the overall reading.